**Why is query redaction in the Agent Proxy called "best effort"? I listed my parameter, so what could slip through?**

The self-hosted Agent Proxy redacts only the parameter names you put in `SELF_HOSTED_AGENT_PROXY_REDACT_QUERY_KEYS`, so a secret anywhere else in the URL still ends up in the check sent to Anthropic. That can happen when the secret is part of the path, when it is embedded in the value of some other parameter, or when a tool sends it under a name spelled differently from the one you listed, for instance `api-key` when only `api_key` is listed. Wherever you can, keep secrets out of URLs altogether.